GitHub Actions identity tokens are single-use by default on the Claude API: the API accepts each one only one time. That clashes with `terraform apply`, which connects once to plan and again to apply. If the Anthropic Terraform provider is configured with the federation environment variables, the apply fails on GitHub Actions. A federation profile saves an access token, and the second connection uses that saved token.